"The response clearly names the file, so why is nothing different on disk?" A developer building a control panel for 3D-printer workshops had asked Claude to adjust a print profile, received a reply mentioning the profile's path, and found the file untouched.

He had enabled the text editor tool (`str_replace_based_edit_tool`) in the Claude API's Messages API, and that tool is client-side: it runs in the developer's own environment. Claude's part is to emit a `tool_use` content block, a structured request that states a command and a path. Reading the file, listing the folder or replacing the text is the application's job.

The fix is a loop in his code: take the request from the `tool_use` block, perform it on the workshop machine, and send the outcome back in a new `user` message holding a `tool_result` content block.